# Comparison: stopping a session yourself versus running out of budget

An interrupt and an exhausted budget both leave a Claude Managed Agents session (beta, header `managed-agents-2026-04-01`) idle, and both produce a `session.status_idle` event. They differ in the stop reason and in what restarts the work.

| | You interrupted | Budget ran out |
| --- | --- | --- |
| `stop_reason.type` | `end_turn`, identical to a normally finished turn | `budget_reached` |
| Meaning | The agent is waiting for input | The session's tracked list cost reached its budget |
| Next step | Send a `user.message` when you have more work | Change or remove the budget |
| Does a `user.message` help? | Yes | No, and neither does any other event |

A third stop reason, `requires_action`, belongs to neither column. It means tool calls need answers, and the response is to answer each blocking call.

After `end_turn`, the event that began the work also continues it. In the Python SDK:

```python
client.beta.sessions.events.send(
    session.id,
    events=[
        {
            "type": "user.message",
            "content": [{"type": "text", "text": "Skip the docs folder and keep going"}],
        },
    ],
)
```

After `budget_reached`, the fix is made to the budget. Set it to a value higher than the list cost already consumed, or remove it, and the paused work resumes automatically. The amount is expressed in cents, so "500" means $5.

The two kinds of stop can coexist in a session with workflow runs. Suppose the budget paused run A and an earlier interrupt paused run B. When you raise the budget, the session emits `workflow_run.status_running` for run A, as it does for every run that the budget paused. Run B remains paused, because an interrupt stopped it.